**Telling two AWS-signed Claude Messages API calls apart**

Two sample curl calls to the Claude Messages API share the same authentication style: AWS SigV4 with an access key, secret key and session token. The signing line reveals which platform each one targets:

```bash
--aws-sigv4 "aws:amz:$AWS_REGION:bedrock-mantle"
--aws-sigv4 "aws:amz:$AWS_REGION:aws-external-anthropic"
```

The call that uses `bedrock-mantle` as host and service name, the path `/anthropic/v1/messages` and the model `anthropic.claude-opus-5-5`, with no `anthropic-workspace-id` header, is for Amazon Bedrock. The one with `aws-external-anthropic`, the path `/v1/messages`, the model `claude-opus-5-5` and an `anthropic-workspace-id` header is for Claude Platform on AWS.